**Offering join and share buttons after a Zoom bot creates a meeting**

After creating a meeting, the sample Team Chat bot in the Zoom plugin (knowledge-work-plugins, Anthropic) offers two buttons, each with a value made from a prefix and the new meeting's ID, read from the API response `meetingData`:

```javascript
{ text: 'Join Meeting', value: `join_${meetingData.id}`, style: 'Primary' },
{ text: 'Share Link', value: `share_${meetingData.id}`, style: 'Default' }
```

The join button is styled `Primary` and the share button `Default`. Both objects use the same three properties, `text`, `value` and `style`, and they form the `items` array of a message element whose type is `actions`.